A business development rep at a translation agency met a prospect at a trade fair last month. She remembers only part of the company name and wants to find that early-stage contact and, now that he has asked for a quote, turn him into a proper deal.

The Pipedrive connector for Claude lists four search tools for finding records in the Pipedrive CRM: `searchDeals`, `searchLeads`, `searchOrganization` and `searchPersons`. Leads, the prospects that have not yet become deals, are handled by three tools across the list. `searchLeads` finds them, `convertLeadToDeal` converts one into a deal, and `getLeadConversionStatus` reports on that conversion. The rep makes her requests in natural language, asking Claude to find the lead from the fair and then to convert it to a deal, and the connector applies her existing Pipedrive permissions throughout.